Lena is building a travel shop on Netlify. This week she needs to accept submitted data, store customer accounts, send visitors to regional pages based on where they are, and serve small versions of photos. She wants to see how such requests are usually phrased to Claude Code.

The marketplace listing for the Netlify Skills plugin offers example prompts that match her four tasks:

- "Create a serverless function that handles POST requests at /api/submit"
- "Set up Netlify DB with Drizzle ORM and create a users table"
- "Add an edge function for geolocation-based redirects"
- "Configure image CDN transforms for responsive thumbnails"

Netlify DB is Netlify's managed Postgres. Plain sentences like these are enough because, once Netlify Skills is installed, its skills activate automatically on Netlify projects and Claude draws on the relevant one.